Not everything the Claude API sends back is JSON. A downloaded file, for instance, is content that a client library has no reason to map onto a typed class. The Anthropic C# SDK handles responses that shouldn't necessarily be parsed through a separate set of methods, which it calls binary-response methods. Awaiting one of them, as in `var response = await client.Files.Download(parameters);`, where `parameters` is a `FileDownloadParams`, gives the caller an object of type `HttpResponse`.